**Support thread: "Why can't Claude watch my build as it runs?"**

*Developer:* My agent uses the bash tool (`bash_20250124`) through the Messages API. Claude asks for `npm install && npm run build`, my server runs it, and the build prints for several minutes. Can I feed those lines to Claude live?

*Support:* No. The bash tool is a client tool: Claude sends a `tool_use` block naming a command, your application runs it, and you send back a `tool_result` block. Nothing streams to Claude in between. Claude sees the build log only once your next request carries the `tool_result`.

*Developer:* So I send the whole log at the end. The API will trim it if it's too long?

*Support:* It won't. Tool results are never shortened by the API, and a request that is too large gets rejected. Cut the output down yourself first. In Python:

```python
def truncate_output(output, max_lines=100):
    lines = output.split("\n")
    if len(lines) > max_lines:
        truncated = "\n".join(lines[:max_lines])
        return f"{truncated}\n\n... Output truncated ({len(lines)} total lines) ..."
    return output
```

Use the same helper for test runs such as `pytest && coverage report`, the other common development pattern alongside install-and-build.

*Developer:* Could Claude page through the log with `less` instead?

*Support:* Not in this session. Anything that waits for input on stdin is out, which includes `less`, `vim` and password prompts. Graphical programs are excluded too, since the session offers only a command line. A command that waits for input blocks the session, so give each command a deadline. When it passes, stop the shell and everything the command started, restart the session, and return the timeout message in a `tool_result` with `is_error` set to `true`.